Publishing a Model Context Protocol (MCP) server to registry.modelcontextprotocol.io, submitting a reference to one, supplying data about a server or its developer (called "Registry Data"), and simply accessing the service all fall under one agreement. California state law governs that agreement, which took effect on 2025-09-02. It is titled the Official MCP Registry Terms of Service, and it follows the Registry, a service still in preview, to any successor location.